Marisol runs operations for a small catering company and spends most afternoons on-site at events. She uses Claude at night, when she finally has time to ask a question or start a task, but by then new bookings and changes have piled up and the work she began in the morning has stalled.

Claude Duet fits her situation because it is a proactive agent. Working with Claude usually begins when a person has time to start something. Claude Duet helps at two other moments. Before Marisol starts a task, it can notice new work or updates and take the first step. After she steps away, it can coordinate work she has already started, whether on her own or with Claude, and keep it moving when she closes the app.